Someone unsure what to do with a legacy system can get an assessment, a map, the business rules and a plan without any code being rebuilt by choosing "Understand it first". That option belongs to `/code-modernization:modernize`, where work with the Code Modernization plugin for Claude Code begins. After a couple of short questions, the command locates the code, records the answers a single time in `INTENT.md`, lays out the road ahead and supplies the exact first command. Later commands take the answers from that file and do not ask again.